In the Anthropic Python SDK, a leading underscore normally marks something as private. That rule covers properties, methods and modules alike, and it holds unless a given name is documented otherwise. One documented exception is the property carrying the value of the `request-id` response header on the objects most methods return. It is named `_request_id`, and it is public despite the prefix.